**Am I right that the Zoho Sprints connector can actually change things, like making a new sprint or editing a work item, as long as it's been allowed to?**

Yes. The Claude marketplace listing for the Zoho Sprints MCP connector says: "With the required permissions, it can create, update, and manage sprints, work items, and project activities." Making a new sprint and editing a work item both fall within that description. The condition you mentioned is part of the listing's claim too, since creating, updating and managing those three kinds of things depends on the connector having the required permissions. An AI assistant using the connector takes these requests in natural language.